**Q: Main deliverable of the employment-legal cold-start interview?**

A jurisdiction table. The cold-start-interview skill in claude-for-legal's employment-legal plugin calls it "the core output" of setup. The table has one row for each state or country in the company's footprint, which is the set of places where the company has employees, and three columns:

| Jurisdiction | Special rules | Auto-escalate |
|---|---|---|

The first column names the state or country, the second lists the rules particular to it, and the third names the matters that escalate automatically there. In the skill's New York row, for example, the Auto-escalate cell reads "Exec hires (pay transparency)."